**Q: For `tool_use_id` I was going to put the tool's name, or maybe generate my own UUID. Does either work with the Claude API?**

Neither is correct. The value has to be copied from Claude's call. Each `tool_use` block, the content block in which Claude requests a tool, holds three things: the tool `name`, the structured `input` and a unique `id`. The `tool_result` block that answers the call must carry that same `id` in its `tool_use_id` field, and that match is what ties the output to the call. An identifier from your own system, such as an event ID, can go inside the result's `content`.

With the Python SDK:

```python
tool_use = next(block for block in response.content if block.type == "tool_use")

tool_result = {
    "type": "tool_result",
    "tool_use_id": tool_use.id,
    "content": json.dumps({"event_id": "evt_123", "status": "created"}),
}
```